**Telling the Claude API where a file is**

An image or PDF meant for Claude can be in one of three places: inside the request as base64 text, at a public URL, or in Files API storage after an earlier upload that returned a file ID. The Claude API learns which one from the `source` field, required on every image block and document block. The matching `type` values within `source` are `"base64"`, `"url"` and `"file"`. This Python block refers to an uploaded image:

```python
{
    "type": "image",
    "source": {"type": "file", "file_id": uploaded.id},
}
```